Four students in a coding bootcamp each want Claude to do more than write text. Ana needs arithmetic in a budgeting app, Ben needs answers to computational questions, Chloe wants her function inputs checked, and Dev is building a shop chatbot that looks up orders.

All four need tool use, in which a developer gives Claude functions to call. The Claude Cookbook published a matching recipe for each in April 2024, all by Alex Albert:

- Ana: "Using a calculator tool with Claude", for arithmetic and mathematical problem solving.
- Ben: "Using the Wolfram Alpha LLM API as a tool with Claude", for computational queries.
- Chloe: "Note-saving tool with Pydantic and Anthropic tool use", which creates validated, type-safe tools from Pydantic models.
- Dev: "Creating a customer service agent with client-side tools", with tools for customer lookup and order management.